`text`, `each` and `accumulated_message` are three ways to read the stream object that `client.messages.stream` returns in the Anthropic Ruby SDK for the Claude API.

- `stream.text` yields the pieces of text in the response.
- `stream.each` yields raw events plus helper events; on a new stream created with `tools:`, these include the tool input fragments.
- `stream.accumulated_message` waits for the end of the stream and returns the final message, with its content and usage.

One restriction applies: `stream.text` has to be used before the stream is consumed. Called after `stream.accumulated_message`, it yields nothing.